**Separate sessions in an effort sweep**

One session per level is a rule of Claude API effort sweeps, which compare cost and quality across values of `output_config.effort`. Editing the top-level value partway through a session invalidates the prompt cache, and the resulting cost figures no longer compare fairly with those of other levels. A test of `low` against `medium`, for example, uses two sessions, each holding its level from start to finish.